Updating many issues at once in Canopy is done by multi-selecting them and then changing assignee or priority, adding or removing labels, moving them to a sprint, or deleting the selection. Single issues support creation, inline editing, watching, sharing by copied link, and epic-story or story-subtask linking. A clone receives a new key, a move to a different project changes the key prefix, and a delete asks for confirmation while offering archiving instead. This is the issue management functionality specified in `prompts/canopy/BUILD_PLAN.md`, in Anthropic's archived GitHub repository anthropics/riv2025-long-horizon-coding-agent-demo.